**So if I correct one of Asana's AI teammates, it remembers my correction for the whole team from then on, yes?**

Only if you are an admin or editor of that agent. AI teammates, Asana's AI agents, have a shared memory with one role-based restriction, as Anthropic's September 29, 2026 article on Asana explains. Anyone can give an agent feedback on a task. Committing feedback to permanent memory, undoing it, or deleting from that memory is reserved for admins and editors. If you hold neither role, your feedback applies to the current task and goes no further.